A report with one heading per group of security controls can be generated directly from Claude Platform's Compliance API Security posture results. The known groups are `capabilities`, `chats_desktop_mdm`, `claude_code_admin_console`, `claude_code_managed_settings`, `connectors_integrations`, `cowork_admin_console`, `cowork_desktop_mdm`, `data_privacy`, `healthy_adoption` and `identity_access`, 10 in total. Because further ones may be introduced, an unrecognized group deserves a separate heading. Each control names its group in the `section` string, for example `"section": "identity_access"` on `sso_enabled`.